**Q: We run Claude Desktop on third-party (3P) through Claude Platform on AWS. Since it goes through a cloud provider, I assumed Anthropic can't tell which usage is ours. Is that so?**

That assumption doesn't hold for your deployment. When Claude Desktop on 3P runs on Claude Platform on AWS, Anthropic can link usage metrics to your organization's workspace. The same is true on Claude Models on Google Cloud (Anthropic managed).

Keep this in mind alongside the telemetry behavior: while essential or non-essential telemetry is on, the app sends Anthropic a random device identifier, stored in the `ant-did` file, together with an organization ID. That identifier holds no name or email address.